**Q: I'm new to this. How does the slide-deck agent in the Eval-Driven Agent Development workshop get created, and what do I do with the response?**

The workshop, in anthropics/cwc-workshops, defines its Claude Managed Agent in a YAML file and creates it by piping that file to the `ant` CLI:

```
ant beta:agents create < ./resources/agent.yaml
```

The output includes an `id` and a `version`. The workshop's CLAUDE.md has Claude insert both as extra keys at the top of the YAML file:

```diff
+ id: agent_abc123...
+ version: 1
  name: workshop-pptx-01-polish
```

One more edit finishes the job: `AGENT_ID` and `ENVIRONMENT_ID` must be updated in `src/create-slides.ts`. Claude is told to do all of this when asked to set up the agent resources.